**Picking the cut point so the API doesn't merge messages**

Reusing the exact `messages` of an earlier request as the input to compaction gives a clean boundary: the turns left after the summary then open with Claude's reply to that request. A boundary is wrong when the message after it shares the last summarized message's role, or is a mid-conversation `role: "system"` entry, because the Claude API merges it into that summarized message. On preserved-thinking models like claude-fable-5-1, this is the rule for the first kept message in the compaction beta (`compact-2026-09-04`).